**Q: Does it really matter which effort setting my token profile came from? Overestimating cost seems like the safe mistake.**

It is the unsafe one here. When you project a Claude model tier's low-effort cost from a token profile measured at a different effort, the result overstates that cost by roughly the effort ratio. In a model × effort cost search, those projections feed the cost-plausibility screen, which decides whether a tier is searched in the grid at all. An inflated number pushes a tier toward exclusion, and exclusion is silent: a tier that might have been the cheapest acceptable option simply goes untested. Use a low-effort profile, or discount the baseline's profile by the measured effort ratio before screening.